# How to recover when MCP tunnel setup rejects your CA

In Claude Enterprise, an MCP tunnel holds at most two certificate authorities (CAs). An Owner (the Owner or Primary Owner role) manages them on the tunnel's page under **Organization settings > Tunnels** in claude.ai. These steps cover Helm and Docker Compose installs, and research preview tunnels only on release 3.0.0 or later.

## Setup says `the CA that you supply is not usable`

1. Read the remainder of the message, which names the requirement that your CA misses, and meet it.
2. If meeting it takes a new CA, find out whether any install uses the CA that setup refused. If none does, have an Owner revoke it first, so that the new CA fits within the limit of two.
3. Bring in the new CA according to your case:
   - The CA can't issue a server certificate for its full 90 days: follow the procedure to replace your own CA. If it is the CA in use, revoke nothing at this point.
   - Any other reason: add the new CA to the tunnel before you supply it to setup.
4. On a first install, go through **Your own CA** again in the Helm or Docker Compose certificate setup, this time with the new CA.

## Setup logs `maximum of 2 non-archived certificates`

1. Together with an Owner, revoke a certificate that is unused. Confirm that first: requests fail immediately on any install that still relies on a revoked CA, and they keep failing until an Owner adds it again or you replace it.
2. Run setup again. If you already removed the install whose setup failed, add the cluster or the host again instead.
3. Test the tunnel with a tool call to confirm the fix.

On Helm, the setup log is available with:

```bash
kubectl -n mcp-tunnel logs job/mcp-tunnel-setup
```